While sketching the signup flow for a hardware-store product finder, a developer registers each store with Claude Platform and discards the response, reasoning that nothing more will be needed.

That step creates a user profile, the record for one end customer, and its `uprof_` ID should be saved alongside the store's account. Later management needs the ID together with credentials for the organization that created the profile; use the same ones that created it.

With both in hand, three tasks are possible:

* Check whether Anthropic has restricted or banned the store, using `GET /v1/user_profiles/{id}`.
* Update the profile with `POST /v1/user_profiles/{id}` when details change, such as a rebrand.
* Delete it with `DELETE /v1/user_profiles/{id}` when the store leaves or asks you to erase its data. A delete can't be undone.